**How to trace one Claude Design migration through the Compliance API**

A migration run publishes Claude Design projects as claude.ai artifacts. These steps gather its events from the Compliance API activity feed.

1. Request the relevant activity types, and keep paging until `has_more` is `false`.

```
GET /v1/compliance/activities?activity_types[]=design_systems_migration_started&activity_types[]=design_project_artifact_published&activity_types[]=design_project_statement_accepted
```

2. Find the `design_systems_migration_started` activity, which records a member starting the run, and note its `design_systems_migration_id` (for example "dsmg_01HX...").

3. Collect the `design_project_artifact_published` activities with the same ID. Each publication that the migration caused carries it.

4. Look for `design_project_statement_accepted` activities, which come from members at HIPAA organizations. Their `design_systems_migration_id` names the migration the member started or joined. Expect no started activity for a migration that never began. When the member moved one project, the acceptance names it in `design_project_id`, a field that is otherwise absent.

5. Read `project_count` on the acceptance as the number of projects on the migration's list at the moment of the member's choice. The member's page may have shown more, and the field is missing where no list existed.

6. Check `omits_unsupported_files` on the started activity. It is true when the member who started a migration of the whole organization chose to publish projects without the files a claude.ai artifact cannot hold, where those files were all that kept a project from being published whole. In every other case it is absent, which includes activities older than the field. A missing value does not show that every file was published, because a migration can leave files out in other ways that this field does not record.